The Archive a Dream endpoint of the Claude API, `POST /v1/dreams/{dream_id}/archive`, can be called on a dream that was archived earlier. In that case it returns the dream unchanged. A dream is an asynchronous job in the Dreams API (research preview) that reads a memory store and past sessions and writes a reorganized version of the store. Archiving hides one from the default list of dreams, and a second call does not reverse that, since archiving can't be undone.